Walter, a retired bus driver, got an AI chatbot set up by his granddaughter and came away with three questions. What goes on during the pause before it replies? Should he believe an answer just because it sounds sure of itself? And what does it know after he mentions his money worries?

Claude Academy's AI Fluency collection has an item for each. The video "What happens when you talk to AI?" walks through what goes on under the hood when an AI appears to be "thinking". "Can you trust what AI tells you?" asks whether a confident, well-organized, perhaps even cited answer can be trusted. "What does AI know about me?" looks at what an AI actually knows when given details such as medical questions, money worries, or emails someone is nervous to send. All three sit under "Understand how AI behaves".